**Q: I've built MCP servers for a while and I'm now adding Events. If a client appears in the Extension Support Matrix's Events column, can I take it that it follows the finalized spec?**

Don't assume so. Most of the Events implementations listed in the Model Context Protocol (MCP) Extension Support Matrix predate SEP-3415 reaching Final status, and they track the draft specification. An entry therefore tells you that a client supports Events (`io.modelcontextprotocol/events`, the extension for subscribing to upstream events and receiving them by poll, push or webhook), but in most cases that support was built against the draft. Also read the cell itself: named delivery modes mean the client supports only those modes, and a check means all three.